A trail-map description service uses two Claude models, and its planner has a note from Anthropic naming a later due date for one of them. The planner is about to move the whole client-screening project for no-retention service to that date.

The extension is narrower than that. On Claude Platform, the steps for checking which customers ("end customers") are eligible for zero data retention (ZDR) must be complete before an end customer is offered ZDR on the models that the check covers. When Anthropic has given a later date for a specific model, that date replaces the deadline for that model alone.

If the second model is covered and has no date of its own, its steps are due before the first ZDR offer. The paperwork may also come sooner: the **Platform Zero Data Retention terms** might need to be accepted before the later date.